**Version and sign-in checks for VS Code users in Claude for Government**

Claude Code 2.1.336 or later is required to connect to Claude for Government, where Claude Code is in early access. That floor applies to the copy VS Code's extension runs, which also obeys the administrator's managed settings. To learn which Claude Code version is bundled, read the extension's version number in the **Extensions** view. Signing in to the gateway from a terminal is a separate requirement: having only the extension is not enough, and the user needs the standalone command-line tool.